For every work item it claims, `ant beta:worker poll --on-work` calls your script with the work item as JSON on standard input and the session details as environment variables. This applies to the `ant` CLI worker for self-hosted Claude Managed Agents (beta). One variable is missing from what the poller provides: `ANTHROPIC_WORK_SECRET`, the work item's secret for its session. Forwarding that secret is left to you.